`CreateBatchInference` opens the lifecycle of a message batch on Claude Platform on AWS, and four more IAM actions authorize the remaining steps:

```text
CreateBatchInference  POST /v1/messages/batches
ListBatchInferences   GET /v1/messages/batches
GetBatchInference     GET /v1/messages/batches/{id}
                      GET /v1/messages/batches/{id}/results
CancelBatchInference  POST /v1/messages/batches/{id}/cancel
DeleteBatchInference  DELETE /v1/messages/batches/{id}
```

In that order, the actions submit a batch, enumerate batches, read one batch along with its results, stop a batch and remove a batch. Only the read action has more than one route.